During code review at a small publishing startup, Olu finds a single function that contacts the manuscript server, decodes the reply, decides which chapter matters and writes the prompt for Claude. Nobody wants to touch it.

The manuscripts are Model Context Protocol (MCP) resources, data an MCP server exposes for direct inclusion in prompts, and a separation of concerns keeps such code clean. The MCP client handles communication with the MCP server. The application logic focuses on how to use the returned data effectively. Olu moves the request and the parsing by MIME type into a `read_resource` function in the Python MCP client, which takes a URI and returns a Python object for JSON resources or a string for plain text. Choosing the chapter and building the prompt stay in the application, which calls `read_resource` whenever it needs the data.